**Letting a rule adjust a classifier run**

One Claude Approvals classifier can run differently for different rules. A rule that wants a thorough run of the custom classifier `change_risk` writes `repo/change_risk(rigor=thorough)`, placing the setting in parentheses after the name. That setting is called an input, and it has to be declared under `inputs` in the classifier's `def.yml`, with a `default` and with either a `values` list or a `min` and `max`. Explain in the prompt how `quick` and `thorough` differ. This feature belongs to the Claude Approvals public beta, open to Team and Enterprise organizations.

```yaml
inputs:
  rigor: { values: [quick, thorough], merge: right, default: quick }
```